**Briefing: Zoom Commerce Scopes for Accounts, Billing, Deals and Orders**

The Zoom plugin in Anthropic's knowledge-work-plugins repository includes a granular scopes reference that pairs each Zoom API endpoint with its OAuth permission strings. For the four Zoom Commerce groups below, every listed scope begins with `zoom_commerce` and ends in `:admin`.

**Account management.** One scope, `zoom_commerce:read:account:admin`, serves two endpoints: listing the accounts associated with a Zoom Partner/Sub-Reseller by account type, and getting account details for a partner, subreseller or end customer. Creating an end customer account uses `zoom_commerce:write:sub_account:admin`. Adding contacts to an existing end customer or to one's own account uses `zoom_commerce:update:account:admin`.

**Billing.** According to the reference, the three billing endpoints share `zoom_commerce:read:billing_documents:admin`. They get the PDF for a billing document ID, get all billing documents for a distributor or reseller, and get detailed information about a specific invoice for a distributor or reseller.

**Deal registration.** Three read endpoints fall under `zoom_commerce:read:deal_registration:admin`: getting a registration's details, getting all valid registrations for a partner, and retrieving the valid Zoom Campaigns that a registration can be associated with. Creating a registration and updating an existing one both use `zoom_commerce:write:deal_registration:admin`.

**Orders.** Getting order details by order reference ID and getting all orders for a Zoom partner use `zoom_commerce:read:order:admin`. Creating a subscription order for a partner uses `zoom_commerce:write:order:admin`, and the same write scope is listed for previewing delta order metrics and subscriptions in an order.